Campaign schedule readiness, a campaign HTML preview and a subject line score are the subjects named by three tools in one Claude marketplace listing. Their exact identifiers are `check_campaign_schedule_readiness`, `get_campaign_html_preview` and `public_render_subject_line_score`. They belong to a set of 14 tools in total, all listed for the Constant Contact app.